**We run the Claude apps gateway. Can I cap what the entire organization spends each month, and what happens when we hit the cap?**

Yes. Claude Code 2.1.361 (January 6, 2027) added a monthly spend limit for the whole organization to the Claude apps gateway. Treat it as a hard stop: once the organization reaches the limit, Claude stops for everyone, so choose the figure with that consequence in mind.

You can see the cutoff coming. The same release added log events that say when the organization-wide monthly limit is nearly used up, and they also report when a group's shared budget is nearly used up. Watching the gateway's logs for those events tells an admin that spending is close to a limit before the organization's users lose Claude.